A score of 77.4% on Anthropic's SWE-bench Pro subset marks what Claude Sonnet 5 achieved with no advisor, over two runs at its default effort. Those solo runs came ten days after the experiments they anchor. The experiments gave Sonnet 5 a second model, Claude Opus 5, to consult: one default-effort run plus an exact replication (August 7 and 8, 2026), and one low-effort run (August 8, 2026). The 77.4% figure is the baseline for both of these advisor pairings, including the low-effort one.